**New EFS bucket, fixed-name roles, trust policy errors everywhere**

**Test setup** has never passed. It says "Anthropic could not assume the verify role", and other checks say a role "must have the setup template's trust policy". One role is `anthropic-efs-ingest`.

**Answer:** That setup comes from an earlier setup file. Enterprise Frontier Safeguards (EFS, in beta) doesn't accept a new bucket whose roles have fixed names, and changing the roles won't make the test pass. Instead:

1. Delete the storage destination in the Claude Console.
2. Restart **Connect storage** with a new bucket name, using the dialog's file or values. With Terraform, use a new folder, and don't apply in the earlier one.
3. Remove the earlier roles afterward only if no other bucket uses them. Then you can delete the unused bucket.